**`allowed_domains` belongs on both tools, whatever the environment**

`allowed_domains` should be set on `web_search` and on `web_fetch` for every type of Claude Managed Agents (beta) environment. How much else restricts those tools depends on the environment:

| Environment | Limits the web tools? |
| --- | --- |
| `limited` | Yes, through `allowed_hosts` |
| `unrestricted` | No |
| Self-hosted sandbox | No |

In the last two cases the environment contributes no boundary, so the tool's list is the agent-level restriction.